**Question:** My new helper for the Anthropic C# SDK uses a beta feature. Should I set the `anthropic-beta` header myself, or make callers remember to do it?

**Answer:** The helper should add the flag automatically, merged with whatever the caller already put in `Betas`. That is the rule in the SDK's contributor guide for any helper or adapter that emits a feature needing a beta flag.

How you add it matters. `anthropic-beta` and the helper-telemetry header are comma-joined sets, so code appends and de-duplicates. It should not overwrite the existing value or emit a second header line. A merge helper for this already exists in `Anthropic.Core`. The guide also asks code to keep a single `User-Agent`.